**Questions and answers about the claude-for-financial-advisors repository**

*What is the repository?*
The GitHub repository anthropics/claude-for-financial-advisors holds Claude for Financial Advisors, an Anthropic plugin that gives financial advisors ready-to-run workflows for Claude Cowork.

*Is it maintained?*
No. Its CONTRIBUTING.md states in bold, "This repository is not actively maintained or monitored." It is published as a reference implementation, and both pull requests and issues may go without a response.

*Who is the contributing guide for, then?*
It is addressed to anyone forking or adapting the plugin. It also applies to any pull request that does get reviewed.

*What formats does an adapter work in?*
Only two: everything in the repository is Markdown and JSON.

*Must a contributor sign anything?*
Yes, the CLA, and only once. The first time someone opens a pull request, the CLA Assistant bot posts a comment that links to `CLA.md` and asks for confirmation. Replying with `I have read the CLA Document and I hereby sign the CLA` makes the check pass.

*How is an ordinary problem reported?*
A GitHub issue can be opened, with the caveat that the repository is not actively monitored and the issue may not receive a response.

*How is a security concern reported?*
It does not go in a GitHub issue. The person reporting it follows `SECURITY.md` instead.